Auth binding is a security requirement of the Tasks extension for the Model Context Protocol (MCP), set out in SEP-2663 (created 2026-04-27). It says that servers MUST perform authentication and authorization checks on each task-related request, to ensure that the client has permission to access the task. The extension's task methods are `tasks/get`, `tasks/update` and `tasks/cancel`, and the checks apply per request rather than only when a task is first created.